"Is the caption run finished yet?" A photo agency's editor asks this several times each afternoon, and the developer answers by updating a shared spreadsheet by hand. A publishing script needs the same answer, but in code.

The captions are produced through the Message Batches API, Claude Platform's way to process many Messages requests asynchronously, and it offers two ways to watch a batch. A person can open the Console at https://platform.claude.com/workspaces/default/messages/batches and look at the batch's state there. A program can call the retrieval endpoint, `messages/batches/retrieve`, which in the Python SDK is:

```python
import anthropic

client = anthropic.Anthropic()
batch_id = "msgbatch_01HkcTjaV5uDC8jWR4ZsDV8d"
message_batch = client.messages.batches.retrieve(batch_id)
print(message_batch)
```

The Console suits the quick human check, and the endpoint suits the publishing script. Either one replaces the spreadsheet.